**What is in the `claudecode/evals` folder of anthropics/claude-code-security-review?**

That directory holds the SAST Evaluation Tool. SAST stands for Static Application Security Testing, and the SAST tool being evaluated is the repository's own Claude Code Security Reviewer, a GitHub Action from Anthropic that uses Claude to analyze code changes for security vulnerabilities. The evaluation tool works on individual GitHub pull requests: you give it one pull request, and it evaluates the SAST tool against that PR. In short, `claudecode/evals` is where the repository keeps its means of evaluating the reviewer one pull request at a time.